Holding the down arrow through a 900-line change is slow, and Chen, a research software engineer, does it daily in Claude Code's earlier diff viewer. That viewer opens with `/diff` outside fullscreen rendering after the `cc-plugin-diff` mod is disabled in `/plugin`.

Its detail view, which shows one file's diff, binds pager-style keys to the standard scroll actions:

| Action | Default | Movement |
| :- | :- | :- |
| `scroll:pageUp` | PageUp | Up half a viewport |
| `scroll:pageDown` | PageDown | Down half a viewport |
| `scroll:fullPageUp` | Shift+Space, B | Up a full viewport |
| `scroll:fullPageDown` | Space | Down a full viewport |
| `scroll:top` | G, Home | Jump to the top |
| `scroll:bottom` | Shift+G, End | Jump to the bottom |

These bindings are part of the `DiffDialog` keybinding context and apply only in the detail view. The defaults of the `Scroll` context, used for conversation scrolling in fullscreen mode, are unchanged.